To spread AI adoption and share knowledge across functions, pilot teams need a structured place to show what they have done. Useful sessions cover three things: frank discussion of the safety considerations and validation approaches found during the pilot, comparisons of analysis speed or documentation time before and after, and live demonstrations inside scientific or regulatory workflows. Anthropic's Enterprise AI Transformation Guide for Life Sciences suggests a monthly AI showcase as one such format.